**`bin/` at the top level of a plugin**

`bin/`, when it is a top-level directory of the plugin, must contain no files in an upload to the Plugins API, which is available to Claude Enterprise organizations. The ban covers any file under that directory, in an upload that creates a plugin as well as one that creates a version. Executables that the plugin needs have to be kept in a different directory.